**Reusing earlier memos and skipping the reformatting**

Two needs come up when a legal team drafts research memos with Claude Cowork. One is starting from earlier work: previous memos on the same question sit in the matter workspace, and the iManage connector retrieves them. The other is receiving a finished file instead of chat text: a Word document in house format, stored in SharePoint, which the Microsoft 365 connector provides.